The initiating-coverage report template, found in the equity-research plugin of Anthropic's anthropics/financial-services repository, fixes one pattern for figure titles:

```
Figure X - [Company] [Specific Metric] [Type of Chart/Analysis]
```

Among the sample titles that the template lists are "Figure 1 - [Company] Stock Price Performance", "Figure 6 - DCF Sensitivity Analysis ($/share)" and "Figure 7 - Valuation Football Field". The bracketed parts are placeholders to be filled in for the company being covered.